The marketing and sales departments at a manufacturer have both asked for Claude inside their slide software. Their Microsoft 365 administrator would prefer one central rollout to walking each person through an install.

Organization admins can deploy Claude for PowerPoint, the add-in for Pro, Max, Team, and Enterprise plans, through the Microsoft 365 Admin Center at https://admin.microsoft.com:

1. Go to Settings, Org Settings, User owned apps and services, and turn on "Let users access the Office Store".
2. Go to Settings, Integrated apps, Add-ins.
3. Search for "Claude for Microsoft 365" in Microsoft AppSource.
4. Assign the add-in to the organization or to specific users or groups.

She assigns it to the two departments' groups. The first step matters, because admin-deployed add-ins may not appear for users where that setting is disabled. Deployment also fails if her admin role is activated through Microsoft Entra Privileged Identity Management.